The default of `sandbox.idleTimeout` was `30m` in self-hosted Claude Managed Agents 0.15.0 and earlier on Kubernetes. Later releases end an idle sandbox, along with its processes, after about 5 minutes. The difference matters if your agents leave processes running. In that case, set `sandbox.idleTimeout` to `30m` when you upgrade, and make the change in every sandbox values file, such as `cma-values.yaml`.